**Three ways to read cost in Claude's organization Analytics API: a comparison**

The beta organization Analytics API on the Claude platform has three endpoints that report spending. All three are `GET` requests under `/v1/organizations/analytics/`, all three cover a date range, and all three express cost in USD. They differ in how the total is divided and in whether the endpoint is labelled Legacy.

| Operation | Path | How cost is divided | Label |
|---|---|---|---|
| Get Cost By Dimension | `/v1/organizations/analytics/cost` | Broken out by dimension | None |
| Get Cost Over Time | `/v1/organizations/analytics/cost_report` | Over time | Legacy |
| Get Per-User Cost | `/v1/organizations/analytics/user_cost_report` | Per user | Legacy |

Get Cost By Dimension has the shortest path, ending simply in `cost`. It returns cost in USD across the date range, broken out by dimension, and it is the only one of the three without a Legacy label.

The other two share the suffix `cost_report`. Without a prefix, `cost_report` is Get Cost Over Time, which gives cost in USD over time across the range. Adding `user_` to the front produces `user_cost_report`, Get Per-User Cost, which gives each user's cost in USD across the range. Both of these are marked Legacy in Anthropic's API reference.

Because `cost` and `cost_report` look alike, they are easy to confuse. They are separate endpoints: the first answers with a breakdown by dimension, and the second answers with cost over time.